**Three myths about raising effort on Claude**

Effort is the Claude API setting for how many tokens Claude spends on a response. The evidence below comes from Anthropic's test on Claude Opus 5.5, which sent one prompt three times at each level. Another prompt or model will produce other numbers.

| Level | Output tokens | Thinking tokens |
| --- | --- | --- |
| `low` | 468–495 | 14–16 |
| `medium` | 540–569 | 77–97 |
| `high` | 450–578 | 19–116 |

**Myth 1: a higher level gives a longer answer.** The prompt asked for a recommendation in under 200 words, and so it set the length. Claude Opus 5.5 returned a visible reply of about 400–480 tokens at all five levels, from `low` through `max`. What changed between levels was the thinking.

**Myth 2: a higher level always thinks more.** Compare the `medium` and `high` rows. The `high` range starts at 19 thinking tokens, while no `medium` run used fewer than 77. One `high` run therefore thought less than every `medium` run. A single run per level can mislead, so test many prompts and compare the averages.

**Myth 3: `max` is one more small step up.** In the same Claude Opus 5.5 test, `max` consumed roughly 5–10 times the output tokens that `xhigh` did. It is far more expensive than the level beneath it, and it should be turned on only for work where you have measured an improvement.